**Base exception classes: `APIError`, `APIStatusError` and the rest**

`APIError` is a base exception class, a general parent of more specific errors, in the Anthropic TypeScript, Python and Ruby SDKs for the Claude API. Python and Ruby add a second base, `APIStatusError`, which TypeScript does not have. PHP also has a pair, named `APIStatusException` and `APIException`. The base class is `AnthropicServiceException` in Java and `AnthropicApiException` in C#.